Three rounds of approved changes into a trial, a principal investigator wants one place in the protocol where a reader can see what changed over time and why.

Section 10.4, Protocol Amendment History, provides it. In the clinical trial protocol template from the clinical-trial-protocol skill in Anthropic's anthropics/healthcare repository, it is a table with four columns: Version, Date, Description of Change and Brief Rationale. The table is intended to capture changes of IRB-approved versions of the protocol, meaning versions approved by an Institutional Review Board. Each change is recorded with a description and the reason behind it.

A second table is easy to confuse with this one. The Summary of Changes table for the current amendment is located in the Protocol Title Page, so the investigator sends readers there for the latest amendment.